**Q: Someone left our team. Is there an API call to kick them out of our Anthropic organization, or do I have to look for something else?**

The Claude API has an endpoint for exactly this, called Remove User. It removes a member from the organization. Send an HTTP DELETE request to this path, with the member's user ID in place of the placeholder:

```
DELETE /v1/organizations/users/{user_id}
```

The full URL is `https://api.anthropic.com/v1/organizations/users/{user_id}`. When the removal succeeds, the response is an object whose `type` is `"user_deleted"`. One limit to know about: the call fails with the error code `cannot_remove_last_member` if that person is the organization's only member.